Pattern A in the `build-mcp-server` skill (mcp-server-dev plugin) is one tool per action, recommended for Model Context Protocol servers with under about 15 operations. Each operation gets a dedicated tool with a tight description and schema, as in the skill's example:

```
create_issue    — Create a new issue. Params: title, body, labels[]
update_issue    — Update an existing issue. Params: id, title?, body?, state?
search_issues   — Search issues by query string. Params: query, limit?
add_comment     — Add a comment to an issue. Params: issue_id, body
```

The skill says Claude reads the list once and knows what is possible, with no discovery round-trips, and each schema validates inputs precisely. It especially suits MCP apps, where each interactive widget binds naturally to one tool.